**Reference card: what an omitted field means in Managed Agents requests**

Leaving a field out of a request is not always neutral in the Claude Managed Agents beta (header `managed-agents-2026-04-01`). Some omissions select a default, and some discard a value that was set on the agent.

| Request | Field left out | Result |
|---|---|---|
| CreateEnvironment | `description` | Allowed; it is an optional string |
| CreateEnvironment | `name` | Not allowed; it is the one field marked required |
| CreateSession | `checkout` on a `github_repository` resource | The repository's default branch |
| CreateSession | `effort` inside a `model` override | The overriding model's default effort level |
| CreateSession | `inference_geo` inside a `model` override | The agent's pin is cleared for this session |

**Environment body.** Besides `name` and `description`, it holds `config` (with `type` of `cloud` or `self_hosted`, `networking` of type `unrestricted` or `limited`, and `packages`) and a key-value `metadata` object.

**Checkout.** To avoid the default branch, send `{"type": "branch", "name": "main"}` for a branch or `{"type": "commit", "sha": "..."}` for a commit.

**Model overrides.** A `model` override appears when `agent` is passed as `{type: "agent_with_overrides", id, version?, ...}`. The last two table rows are the ones that surprise people, because the agent's own values do not fill the gap. An agent's `effort` is never inherited by the override, while an `effort` written inside it is applied. Likewise, an `inference_geo` written inside the override is applied, and repeating it there is how the pin stays in force for the session.